**Q: I'm an admin and haven't been able to turn on Claude Science in Claude. Where does that leave my team now that the standalone app is closed?**

Members can use Claude Science (beta) only once it's available for your organization and you turn it on. Their work from the standalone app stays where it is, but they can't use the app to access it. App access ended on December 16, 2026 (January 8, 2027 for Enterprise).

Check availability at **Organization settings > Claude Science**. If you're waiting for access, you'll get an email when you can turn it on. Meanwhile, members may be able to add their app work to Claude if **Allow members to add previous Claude Science app work** is on. With HIPAA compliance enabled, members can't add work after March 31, 2027.